The `customize` skill in the Claude marketplace plugin Legal Clinic offers guided customization of the legal clinic profile. With it, a user changes one thing without re-running the whole cold-start interview, which is the professor's one-time clinic setup. Items it can adjust include the clinic profile, jurisdiction, supervision style and practice-area templates.